Preview text that a client misses while disconnected from a Claude Managed Agents stream can't be fetched again as deltas. Opening a new connection brings no replay, and no re-request mechanism exists. Delivery is tied to one open, opted-in connection, whether it reads a whole session's stream or a single session thread's stream. This no-replay behavior is a limitation of event deltas, the beta feature whose `event_delta` events carry an agent's response text as the model generates it.